Projects in Claude Enterprise provide reuse that is similar to what skills offer. A project's instructions and files persist for everyone the project is shared with. The difference matters for spend: project context is present in each conversation within that project, whereas a skill is loaded on demand, only when a task calls for it.